**Q: My Claude Messages API request mixes documents, my own `search_result` blocks and web search. How do I map a citation's `search_result_index` back to the right item? I assumed everything shares one numbering.**

The numbering isn't shared. In a citation of type `search_result_location`, `search_result_index` is the 0-based position of the cited result among all `search_result` content blocks in the request. Count those blocks in the order they appear across messages and tool results: the first is 0, the second is 1, and so on.

Two things stay out of that count. `document_index` is counted separately, so documents don't shift the number. Server-side web search results are not included in `search_result_index` either.